The **Provider** field decides what the rest of the Claude Console's OpenTelemetry destination form asks for. (A destination tells the Claude API where to send spans and how to authenticate.) If you select a listed observability platform, the Console requests that platform's details, such as an API key, in place of **OTLP endpoint URL**, **Request headers**, and **Traces endpoint URL**. If your platform isn't in the list, select **Custom**. The **Name** field, where you might enter "Acme's observability platform," is optional.